**A read-only directory holding the Claude API identity token**

In the example EKS setup for Claude API Workload Identity Federation, the container sees its token under `/var/run/secrets/anthropic.com`, mounted with `readOnly: true`. The Pod runs with `serviceAccountName: inference-worker`, a ServiceAccount in namespace `inference` that carries the `eks.amazonaws.com/role-arn` annotation. Kubernetes fills the directory from this source:

```yaml
volumes:
  - name: anthropic-token
    projected:
      sources:
        - serviceAccountToken:
            audience: https://api.anthropic.com
            expirationSeconds: 600
            path: token
```

The projected volume behind that mount is named `anthropic-token`.